**What to prepare before analyzing gene expression data**

Differential expression results, normalized counts, and other quantitative genomics data are all suitable starting material, provided they are saved in CSV or TSV format. A researcher who has such files already holds everything that is mandatory, because a link to research databases is an optional addition. Uploading those CSV or TSV files supplies the required context for genomic data analysis with Claude, which uses them for its computations and visualizations.